**Will my unused limit resets still be there if I resubscribe to Claude?**

*I'm taking a break from Claude Pro for a few months. I have some limit resets I never used, and I was planning to keep them for when I come back. Safe to do?*

Don't count on it. Anthropic can't guarantee that unused limit resets will be available if you resubscribe. When you cancel a Claude Pro, Max, or Ultra subscription, use any remaining limit resets before the plan ends. You have some time to do this, because the cancellation only takes effect at the end of your current billing period and the paid plan keeps working until then.